**Questions and answers for a research organization looking at Claude Science**

*Where does Anthropic explain how to bring Claude Science into a research organization?*

Anthropic does so in the Claude Science product guide, which goes deep on deployment inside a research organization. The guide includes a roadmap for rollout and examples drawn from customers, and it responds to the questions that IT leaders and CIOs (chief information officers) raise.

*Is the guide only about Claude Science?*

No. Before it turns to deployment, the guide addresses the choice among Claude surfaces, meaning the different forms in which Claude can be used, and covers which one suits which occasion.

*What kind of product is Claude Science, and what is its status?*

It is an application from Anthropic, and the guide gives its status as beta. According to Anthropic, it is meant for every digital step of life science.

*What problem does Anthropic say it addresses?*

The guide calls Claude Science "Anthropic's answer to the toil tax on every experiment." The expression "toil tax" is Anthropic's wording.

*Where is it designed to run?*

By Anthropic's account, the beta application is built to operate next to the scientist's data.

*What does Anthropic claim about its results?*

The guide names three properties that Claude Science is built to give its results. A scientist should be able to trace them, to reproduce them, and to defend them.